**Q: Writing an onboarding shell script for people using Claude Models on Google Cloud (Anthropic managed). What should it export so their tools target the right place?**

Export two variables, one for the Google Cloud project ID and one for the workspace ID:

```bash
export ANTHROPIC_GOOGLE_CLOUD_PROJECT="my-project-id"
export ANTHROPIC_GOOGLE_CLOUD_WORKSPACE_ID="wrkspc_01AbCdEf23GhIj"
```

Substitute your own values. The workspace ID starts with `wrkspc_` and appears under **Settings > Workspaces** in the Claude Console. The SDK client for this offering (`AnthropicGoogleCloud`, currently in beta) picks up both variables, and so does the `ant` CLI. One caution for your script's users: an `ant` CLI version that doesn't support Claude Models on Google Cloud (Anthropic managed) ignores both variables, so ask people to install or update to the latest version.